**The Gmail Connector for Claude: Purpose and Reading Tools**

The Claude marketplace on claude.com lists a Gmail connector, an integration that links a user's Gmail to Claude. Its tagline summarizes the job in one line: "Draft replies, summarize threads, & search your inbox". One of those three activities produces new mail, while the other two concern mail that is already in the mailbox.

According to the marketplace listing, once Gmail is connected Claude can search through the user's messages and read entire email threads. A thread is the chain of messages that make up one conversation, and reading all of it lets Claude give the user context on the exchange. The listing presents this as a way to find important emails quickly, understand long conversations and stay on top of the inbox.

The connector exposes its functions as tools, which are named operations available to Claude. Three of them deal with finding and reading mail: `search_threads`, `get_thread` and `get_message`. As the names indicate, the first searches, the second retrieves a thread, and the third retrieves a message.

The listing names three situations that the Gmail connector suits. The first is finding a message that the user remembers sending. The second is catching up on email chains that the user missed. The third is preparing for meetings. All three depend on locating the relevant mail and then reading it, which is the work that the search and retrieval tools cover.